**Our firm has a huge pile of documents to get through for an acquisition, and having people read every one is slow and expensive. Is that a sensible job for Claude, or am I reaching?**

It is a sensible job. Needing to review many legal documents efficiently and affordably is one of the main signs that an LLM such as Claude is a good fit for legal summarization. Manual review at scale eats both time and money, whereas Claude can work through very large sets of legal documents rapidly and summarize them, cutting both costs significantly. Due diligence, which is your case, is one of the tasks where this matters most, along with contract analysis and litigation discovery.